Nobody has published a connector for the ERP that a contract developer's client runs, so she is weighing two routes: call its programming interface or read its database. The access ladder in Anthropic's Claude for Manufacturing plugin, used by the `custom-connector` skill, ranks them in that order. Tier 3, a documented API behind a scoped custom MCP wrapper (a connector built for Claude), is real-time, has a medium build cost and is maintained by whoever builds it. API access may be a paid license tier, rate limits apply, and the vendor may deprecate the API. Tier 4, a read-only database view or replica, is near-real-time and also medium cost, maintained by the builder together with the customer's database administrator. Schema changes break it silently, and it may void vendor support. She would drop to Tier 4 only if Tier 3 does not work.